Two situations make Anthropic's server ask an MCP server to cancel a long-running call in Claude Managed Agents (beta, async tools required). One is that Anthropic's server ends the script behind the call, an interrupt being an example. The other is that the call asks for input, which no session can supply. The call closes with an error result either way, and cancellation isn't guaranteed to stop the job on the MCP server. These rules cover calls that run as MCP Tasks.